**Update Bundle Plugins: keeping existing entries**

Update Bundle Plugins, the beta Claude API method for Claude Tag Bundles, always lets a Bundle keep a Plugin that it already holds. The caller sends that entry back, as it is, in the `plugin_ids` array. The rule that a Plugin must be available to the organization applies to Plugins that the update adds, so it does not block an entry that is merely being retained.